**Q: Surely the customer copy of an 8D should name the operator on shift, for accountability? I'd expect Claude for Manufacturing to keep that in.**

It doesn't. The root-cause-capa skill in Anthropic's Claude for Manufacturing plugin takes operator and technician names out of a customer-facing 8D (the corrective-action report sent to the customer) by default. Its reasoning has two parts. The customer needs to know that a work-instruction gap existed and has been closed, and the name of the person on shift adds nothing to that. Also, once a name is in a document that leaves the building, nobody controls where it goes. In the skill's example, the D3 entry "Held at cell B by R. Nunes" becomes "Held at the cell".